An application does not have to open its own connection to a remote MCP server before Claude can use the tools hosted there. In the Messages API, Anthropic can make that connection server-side and let Claude call the tools directly. The beta feature that does this is the MCP connector. Because it is a beta, the call goes through the SDK's beta method, `client.beta.messages.create(...)`, and carries the beta flag `mcp-client-2025-11-20`.